**Writing JSON schemas by hand for Claude's structured outputs is getting tedious, and they drift away from my Rust types every time I refactor. Is there a better way?**

The Anthropic Rust SDK can derive the schemas from your types. That ability is optional and comes from a Cargo feature called `schemars`, which adds JSON schemas derived from your own Rust types for use with structured outputs. Switch it on with one command:

```bash
cargo add anthropic --features schemars
```

With the feature enabled, the type definition is where the schema comes from, so you stop maintaining a second copy by hand. The SDK's reference is at https://docs.rs/anthropic. Note that the Rust SDK is in beta, and minor releases before version 1.0 can include breaking changes.